**`allowed_ips: 10.0.0.0/8` is a sample to tighten**

`upstream.allowed_ips` lists IP ranges in `config/mcp-proxy.yaml`, the proxy config of a Claude Enterprise MCP tunnel on Docker Compose, and it protects against server-side request forgery. The reference file ships this value:

```yaml
upstream:
  allowed_ips:
    - 10.0.0.0/8
```

Edit it when you create the file. The goal is the narrowest set of ranges that still covers every server that you route to.